**How to Run a Tool Use Exchange with Claude**

Tool use is the mechanism by which Claude asks your application for outside data and then uses that data in its answer. Whether you are planning an integration on Google Cloud's Vertex AI or sketching the logic on paper, build around four steps that pass control back and forth between your application and Claude.

**Step 1: Send the initial request.** Pass Claude the user's question. Alongside it, include instructions that explain how extra data can be obtained from external sources. Both parts belong in this first message.

**Step 2: Read Claude's tool request.** Claude examines the question and determines that it lacks some information. What it returns at this stage is a request that spells out the specific data it needs. Treat this as input for your code, because the user's answer has not been written yet.

**Step 3: Retrieve the data.** Run code on your own server to fetch what Claude asked for from an external API or a database. This step is your responsibility. Claude identifies the data it wants, but it does not execute the retrieval.

**Step 4: Return the data and collect the final response.** Send the results of your lookup back to Claude. It then produces a complete reply built from two inputs: the question the user originally asked and the fresh data you supplied.

A quick check on ownership helps when dividing the work. Your application sends the opening message, performs the retrieval and passes the results back. Claude decides what to request and composes the final response.